After a restart, one of an aquarium's self-hosted Claude Managed Agents servers logs an old list of allowed hosts, although the operator has just added the membership MCP server to the settings file. The aim was to turn on workload authorization grants (WAG, in beta), so that the membership agent gets its own OAuth token.

The operator should look for the variable `CMA_MCP__ALLOWED_HOSTNAMES`. When it is set, even to an empty value, it overrides `mcp.allowed_hostnames` in the file, so the variable has to be changed too.

After the next restart, each server must log three things:

- the `mcp.allowed_hostnames` list
- `workload authorization grants are signed`
- `cma-server listening`

The requirement applies to every server, so the operator reads each log separately and compares the logged list with the intended hosts and ports.